**Q: I type my slash command in Zoom Team Chat and get silence. I'm not sure whether the bot never hears me or can't reply. What should I look at?**

The troubleshooting table in the Zoom plugin's chatbot setup example treats these as two issues. The plugin is partner-built and sits in Anthropic's knowledge-work-plugins repository.

When the bot doesn't respond, check that ngrok is running and that the URL is correct. ngrok is the tool the example uses to expose the local server at an HTTPS address, started with `ngrok http 4000`.

When messages aren't sending, verify that the Bot JID and Account ID are correct. The sample keeps them in its `.env` file:

```bash
ZOOM_BOT_JID=v1abc123xyz@xmpp.zoom.us
ZOOM_ACCOUNT_ID=your_account_id
```